A wine-pairing recommender on Claude Opus 5.6 is about to gain two pieces of custom code: one that re-sends the conversation when a turn pauses, and one that catches an error when an answer runs out of room. Before writing either, the developer checks which `anthropic` Python package version is installed.

From version 1.1.0, the Claude API tool runner (`client.beta.messages.tool_runner(...)`, in the beta namespace) resumes `pause_turn` itself. That stop reason appears when a server-side tool hits its iteration limit. On 1.1.0 or later the re-send code is unnecessary, while earlier releases need their own handling of paused turns.

The second piece needs a different design. A truncated text answer is simply the runner's final message, so the recommender reads that message's `stop_reason`, for example from `stream.get_final_message()` when `stream=True` is set, and treats `max_tokens` as a cut-off reply.